**I set `mcpWriteToolsAlwaysAllowEnabled` to `false` after our Claude Desktop rollout, but scheduled tasks are still changing things in Microsoft 365 without prompting. Why?**

The timing explains it. Claude Desktop 20.12914.0 or later lets a user choose **Allow for all tasks** for most write tools of the local Microsoft 365 connector, and that approval can extend to scheduled tasks in the Claude tab. If you set only `mcpWriteToolsAlwaysAllowEnabled` to `false` after devices update, those scheduled tasks still use each **Allow for all tasks** that a user had already given.

The key is meant to be set before devices update, and it adds no prompt in Auto mode or bypass permissions mode. To have Claude ask before every call in every mode, set the tool to `"ask"` in the connector entry's `toolPolicy`.